**Q: The API returned an enum value that the Ruby SDK's models don't recognize. Where does the fix go? And what about a bug in retry handling?**

Those two problems have different homes, and neither is a local patch by preference. The CLAUDE.md guide in anthropic-sdk-ruby asks contributors to fix things upstream first wherever they can. An unknown enum member is a response the models can't represent, like a missing required field or a nullability mismatch, and it belongs in the OpenAPI spec from which much of the SDK is generated. A missing parameter or an out-of-date doc string belongs in the spec as well. A retry bug is broken generated infrastructure under `lib/anthropic/internal/**`, which covers transport, retries, SSE and multipart handling, and coercion. That kind of fix belongs in the code generator.